**Which SDK upgrade gives me `GetFinalMessage()` in Go?**

*My build fails on `stream.GetFinalMessage()`. I figure my dependency is stale. What should I bump?*

The call itself is the mistake: the stream in the Claude API Go SDK has no `GetFinalMessage()` method. Delete that line and build the message from the events. Start with an empty `anthropic.Message{}` and pass it every event through `Accumulate`:

```go
stream := client.Messages.NewStreaming(ctx, params)
defer stream.Close()
message := anthropic.Message{}
for stream.Next() {
    if err := message.Accumulate(stream.Current()); err != nil {
        log.Fatal(err)
    }
}
if err := stream.Err(); err != nil {
    log.Fatal(err)
}
```

Once the loop has finished and `stream.Err()` is nil, `message.Content` has the complete response, which is what you wanted from the missing method.